Priya, a senior backend developer, has been picked to try out her company's new AI coding tool before everyone else. She wonders whether to spend her first week designing custom setups or simply doing her normal work with it. Anthropic's guide "Scaling agentic coding across your organization" advises that pilot developers, the initial group of 20-50 in a rollout, spend time using Claude Code for common use cases.

Two reasons are given. The guide calls this hands-on use the best way to realize which customizations are useful, and also the best way to make sure the tool works well with the organization's codebase. Priya therefore takes the tasks her team handles most often, works through them in Claude Code against the company's real code, and notes where a customization would have helped.